**Just checking: in the ShopCo example skill's Snowflake notes, DIV0 gives 0 and DIV0NULL gives NULL, right?**

Right. The Snowflake dialect notes in the example skill generated by `data-context-extractor`, from the `data` plugin in Anthropic's anthropics/knowledge-work-plugins repository, give those two functions under "Safe division": `DIV0(a, b)` returns 0 and `DIV0NULL(a, b)` returns NULL.

The example, written for the fictional company ShopCo, uses `DIV0` in a sample query in `references/orders.md` to compute a weekly return rate, dividing the count of orders with returns by the count of all orders:

```sql
DIV0(SUM(CASE WHEN return_amount > 0 THEN 1 ELSE 0 END), COUNT(*)) AS return_rate
```